After a long drafting session was condensed, a grant-writing assistant on the Claude API lost track of the funder's word limit and of which chapters were already approved. The developer had recently supplied one line of guidance for the summary: "Remember the applicant's preferred tone."

The session uses compaction, the server-side edit that summarizes the conversation and continues. A custom `instructions` string takes the place of the default summarization prompt; it is not appended to it. A string that covers only tone therefore no longer asks for the task-critical state that the default would have kept.

The fix is to write `instructions` as a complete prompt, for example:

```text
Summarize the session so drafting can continue. Keep the funder's
limits and deadline, approved and unfinished chapters, open
questions, and the applicant's preferred tone.
```